Daniel's Claude Code plugin for generating API clients relies on a `postinstall` script that builds a helper file. Installed from his team's marketplace, where it is listed as an npm package, the plugin arrives without that file.

This follows from how Claude Code handles an `npm` plugin source, the `marketplace.json` entry type that fetches a plugin from a package. Claude Code fetches the package with the user's npm client, but install scripts such as `preinstall` or `postinstall` never run, and dependencies aren't installed during that fetch.

Dependencies come later, on one condition: if the package has a supported lockfile beside its `package.json`, Claude Code installs those Node.js dependencies in a separate step. Scripts are disabled in that step too. Daniel therefore builds the helper file before publishing so it is part of the package, and includes a supported lockfile for the dependencies his plugin needs.